`is_error` is what Claude Platform provides for handling errors in Claude's tool calls. It belongs to the same area of work as parsing `tool_use` blocks and formatting `tool_result` responses, the tasks a developer takes on when handling tool calls in application code. The SDK tool runner, which is in beta on every Claude model, handles error wrapping automatically as part of running the agentic loop.